**Why fillets, ribs and bosses update when one dimension changes**

When fillets, ribs and mounting bosses regenerate by themselves after `wall_thickness` is raised from 3mm to 4mm, the reason is that those features were defined relative to that dimension. This dependency is what makes a CAD model parametric: it is constructed from dimensions on which other geometry relies. The design-space-explore skill, part of Anthropic's Claude for Manufacturing plugin, describes a parameter that behaves this way as "driving".